**The error path in the Zoom plugin's webhook endpoint**

The `catch` block of the `/webhooks/zoom` route, in the partner-built Zoom plugin's meeting-events example (anthropics/knowledge-work-plugins), responds with HTTP 200 even though an event handler has thrown an error. The code comments give the reason, which is to prevent Zoom from retrying. The error is written to the log so that it can be investigated.

```javascript
} catch (error) {
  console.error(`Error handling ${event}:`, error);
  // Return 200 to prevent Zoom from retrying
  // Log error for investigation
  res.status(200).send();
}
```